A platform engineer wants a weekly total of how much data each third-party integration received from Claude, and he has been asking integration owners for their own logs. The Compliance API activity feed (`GET /v1/compliance/activities`) already has the numbers, on the `claude_file_exported` activity that records a file being exported from Claude.

He keeps the activities where `export_destination` is "connector". For those, three fields are set. `mcp_server_id` is the tagged ID of the connector (MCP server) the file was sent to, such as "mcpsrv_01Ab...". `size_bytes` is the exported file's size in bytes. `destination_confirmed` says whether the destination confirmed receiving the whole file. Summing `size_bytes` by `mcp_server_id` gives his report. All three fields are optional and nullable, so his code should not expect them for other destinations such as "device" or "google_drive".